**User settings that a project file cannot override**

A project's `.claude/settings.json` lost the ability to override three entries in user settings when Claude Code 2.1.353 shipped on December 18, 2026. The file `settings.local.json` was the exception, since the user-level entries did not win over it. The three entries were `disableAllHooks`, `disableSkillShellExecution`, and `skipWebFetchPreflight` when it is set to `false`.